**Change-approval table: four proposed edits to a cached Claude API agent**

A team maintains a spreadsheet automation agent on the Claude API. It uses prompt caching, where `cache_control` markers set breakpoints in a prefix ordered `tools`, `system`, `messages`. Before each release, a reviewer notes the cache effect of every proposal.

| Proposal | Cache effect | Verdict |
| --- | --- | --- |
| Add web fetch only on turns that mention a URL | System and messages caches are invalidated when the tool appears, and again when it is removed | Rejected; enable it for the whole conversation |
| Use web search per turn in place of web fetch | Same pitfall, because enabling or disabling either web tool invalidates system and messages | Rejected |
| Treat a cache miss as a sign that code execution state was lost | Container state is independent of the prompt cache | Rejected |
| Introduce computer use to operate a desktop spreadsheet program | Screenshot presence affects the messages cache | Approved with conditions |

The computer use approval has two conditions. First, `cache_control` goes on the computer use toolset entry itself, since the marker is not accepted inside a member's `configs` entry. Second, the team accounts for screenshots, knowing that toggling images between present and absent invalidates the messages cache.

The reviewer added a remark for whoever reads the usage figures. Web search, web fetch and code execution are server tools. Once a request has at least one `cache_control` marker, the API automatically puts a breakpoint on a server tool's result, always with the 5-minute TTL. Those writes show under `cache_creation.ephemeral_5m_input_tokens` in the response `usage`, even if all of the team's own markers use a 1-hour TTL.